Every Friday, a contractor building a menu-allergen explainer for restaurants signs out of the `ant` CLI with the broadest command he knows. Every Monday he has to pick his workspace in the browser again, and his other profiles have vanished.

He's using the wrong one of two commands:

```bash
ant auth logout        # active profile's credentials only
ant auth logout --all  # every profile, settings included
```

A profile holds a sign-in along with its organization and workspace. `ant auth logout` removes the stored credentials of the active profile, the one used when a command names none, and the profile keeps its organization and workspace for later sign-ins. `ant auth logout --all` clears every profile, those settings included.

For the Friday routine, plain `ant auth logout` fits. Monday's `ant auth login` then reuses the same organization and workspace.